Hana is the Primary Owner of a consultancy's Claude Enterprise organization. Her admins want to see what teams get done with Claude, what it costs and where sessions stall, and they say they have nothing to run.

They need smart reports, which are off by default. An Owner or Primary Owner turns them on:

1. Go to Organization settings > Capabilities.
2. Find the Analytics section.
3. Turn on the "Smart reports" toggle.

This makes smart reports available to the organization's admins with analytics access. A second toggle, "Allow attribution to individual users," is optional and also off by default.

Organizations that use customer-managed encryption keys (CMEK), a HIPAA configuration, or a hybrid deployment that runs inference on their own cloud provider can't use smart reports. With zero data retention for Claude Code, reports cover chat and Claude Cowork only.